**Decision guide: a Zoom Meeting SDK for Web join that fails**

This guide covers join failures tied to the meeting number, the password or an existing session, following the advice in the Zoom plugin from Anthropic's knowledge-work-plugins GitHub repository.

**Does the error say "Meeting does not exist" (3001 or 3610)?**
- Check the number for typos, and make sure it is the 9-11 digit meeting number rather than the Meeting ID from the API.
- If the meeting was deleted or has expired, create a new one.
- If it has not started yet, wait for the host or enable "join before host".

**Is it a password error although the password is correct?** Look first at the parameter name, because the SDK's two views spell it differently:

```javascript
// Client View - capital W
ZoomMtg.join({
  passWord: 'meeting123',
});

// Component View - lowercase
client.join({
  password: 'meeting123',
});
```

If the spelling matches your view and you see "Wrong meeting password" (3004), three explanations remain. The value may have space or encoding issues, the password may have been changed after you obtained it, or you may be passing the URL-encoded form directly. Extracting the value from the invite link is the suggested fix:

```javascript
const url = new URL(inviteLink);
const password = url.searchParams.get('pwd');
```

**Does the error say "Another meeting running" (3005)?** The user is still inside another SDK meeting instance. Leave that meeting, then join the new one:

```javascript
ZoomMtg.leaveMeeting({});
```